`~~category` placeholders let Cowork plugin files, such as skills and agents, refer to tools generically. Each one stands for whatever tool the user connects in that category; `~~project tracker` might mean Asana, Linear, Jira or another project tracker with an MCP server. Anthropic's create-cowork-plugin skill gives this example:

```markdown
Check ~~project tracker for open tickets assigned to the user.
Post a summary to ~~chat in the team channel.
```

The cowork-plugin-customizer skill replaces the placeholders with specific tool names during customization.